**Q: I only skimmed the TechStart hiring report in claude-cookbooks, but my impression was that it says yes to the three engineers, just not all at once. Did I read that right?**

You did. The sample report `hiring_decision.md`, in the chief of staff agent folder of anthropics/claude-cookbooks, gives its fictional company TechStart Inc the recommendation "CONDITIONAL APPROVAL WITH STAGGERED APPROACH", with milestone-based gates to manage risk. Staggering means hiring one engineer per month over three months. The report scores that option 9/10 and calls it the "Best risk-adjusted approach". Its reasons are that one-time costs are spread to $43K a month, the initial burn increase is $22K a month instead of $65K, integration quality is higher, and the risk profile is lower.